`artifactsEmbeddedVideosEnabled` ("Allow embedded videos in artifacts") is a boolean key in Claude Desktop on 3P (third-party mode), available since version 20.3155.0. It lets artifacts play videos from YouTube, Vimeo, Loom, and Google Drive, each player loading straight from its site. The key is on unless set to `false`; in Claude for Government it is off unless `true`. When off, a slide links to the video instead. Where Claude runs on people's computers, `disableNonessentialServices` also turns videos off, and an organization under HIPAA gets none.